HTML comments in CLAUDE.md changed behavior in Claude Code 2.1.72, released March 10, 2026. When the file was auto-injected, anything written as a comment was hidden from Claude:

```
<!-- ... -->
```

The hiding had a limit. If Claude opened CLAUDE.md with the Read tool, the comments remained visible to it.